A staff accountant at a regional distributor has been asked to show how the accrued freight liability moved from last month's figure to this month's. She knows the two end numbers but needs every step between them backed by the books.

What she needs is a roll-forward schedule, and the roll-forward skill builds one. The skill belongs to the month-end-closer agent plugin in Anthropic's GitHub repository anthropics/financial-services. It works on a balance-sheet account and follows one relationship: beginning balance plus activity less reversals equals ending balance. Each component is tied to the general ledger (GL), the company's main accounting record, so every figure on her schedule traces back to the ledger. The repository states that its agents draft work product for review by a qualified professional and do not post to a ledger, so the schedule still goes to a person for sign-off.